A passing eval at `low` effort is the signal that a Claude API workload can try the next cheaper model tier. Reaching that signal requires first testing the effort levels of the model already in use. After the move down by a single tier, effort goes back to the new tier's own default and the downward sweep repeats. Each change is one notch and is scored on the eval, and the process ends once there is no cheaper tier left. This procedure is the stepping-down method.